Rosa builds a support agent for a logistics company on the Claude API. Early in each conversation the agent pulls a huge shipment history through a tool, finds the one delayed parcel it needs, and moves on. Ten turns later, her input token counts are still enormous, although nobody mentions that history again.

This is what happens in an unmanaged multi-turn agent on the Claude API. A tool result becomes part of the message history, so it occupies the context window on every later turn, even after the useful insight has been pulled out of it. Cost compounds along with those intermediate tokens. Rosa's application has to manage the growth. Context editing, a beta feature enabled with `betas=["context-management-2025-06-27"]`, prunes stale content, and its `clear_tool_uses` edit removes older tool results once the conversation crosses a token threshold that she sets.